In-house legal could be 100x more impactful than it currently is, in one executive's view, if a company had an on-demand lawyer who was instantly available, personalized and controlled for that company. The same forecast pictures in-house legal becoming "the tendrils that spread through the entire company and accelerate every single team." This is a prediction, made by Wordsmith CEO Ross McNairn in Anthropic's customer case study on Wordsmith's use of Claude.